Under-reporting what an RBAC Role can actually access is the risk for code that counts only individually named feature entitlements, such as `chat`, in the role's permission list. A role in a Claude Enterprise organization may get its product features from a single row instead. The fix is to expand that row and count each product-feature entitlement it covers as granted. The rows to watch for are the blanket capability-access modes, `capability_access_all` and `capability_access_all_ga`, returned in `action` by the Claude API's beta List RBAC Role Permissions endpoint, which only Claude Enterprise organizations can call.